Asking for an MCP task's output too early produces an error response. A requestor that tries to fetch a result while the task is, for example, still `working` may see the message "Cannot retrieve result: Task status is 'working', not 'completed'". Only the `completed` status permits retrieval under SEP-1686, the Model Context Protocol Tasks proposal (created 2025-10-20, experimental tasks in the `2025-11-25` specification). For every other status, the proposal obliges the receiver of the `tasks/result` request to return the JSON-RPC code `-32602`, known as Invalid params.